An organization running Claude in Microsoft Foundry may ask how much its existing Azure controls already cover in three areas: access, usage limits, and visibility. A related question is where the Claude apps Gateway belongs next to those controls, given that it adds per-user identity, dollar caps, and team attribution for developer tools like Claude Code. Anthropic put both questions on the agenda of its November 12, 2026 webinar, "Claude in Microsoft Foundry: control the cost, prove the value."